# Questions and Answers on What Invalidates the Claude API Prompt Cache

**Does prompt caching reuse any repeated passage, wherever it sits in the prompt?**

No. Prompt caching in the Claude API is a prefix match. Once something in the prefix changes, everything that follows the change is invalidated, even text that is identical to the previous request.

**How close do two prompts have to be?**

They have to be identical at the byte level. A breakpoint is a `cache_control` marker on a block, and the cache key comes from the exact bytes of the rendered prompt up to each breakpoint. One differing byte at position N invalidates the cache for every breakpoint at a position >= N.

**My JSON holds the same data with the keys in another order. Does that count as a change?**

Yes. A reordered JSON key alters the bytes, just as a timestamp or a different tool in the list does.

**Why did swapping one tool cost me the cached system prompt, which I never edited?**

The render order is `tools` -> `system` -> `messages`. Tools come first, so a different tool changes bytes ahead of the system prompt and the whole conversation. The same order is the reason a breakpoint on the last system block caches tools and system together.

**If I add a breakpoint on each new turn of a conversation, are the older ones wasted?**

They stay useful. Earlier breakpoints remain valid read points in a multi-turn conversation, so cache hits accrue incrementally as the conversation gets longer. Appending a turn adds bytes after those breakpoints and leaves the prefix before them untouched.